An IT engineer at a grocery distributor paused a key during a server migration and now cannot find where to switch it back on. Meanwhile the Claude Compliance API answers the export script with 401 `API key has been deactivated.`

The place to re-enable a disabled key depends on its kind:

* A Compliance Access Key (`sk-ant-api01-...`) is re-enabled on the API settings page in claude.ai, found as **API** under **Organization settings**.
* A Console Admin API key (`sk-ant-admin01-...`) is re-enabled on the Admin keys page in the Claude Console, at `platform.claude.com/keys/admin-keys`.
* If the parent organization is enrolled in Centralized Management, a key that works across all organizations is re-enabled by a parent organization owner, on the API keys page of admin.claude.com.

These steps work only for a disabled key. A deleted one cannot be restored and has to be replaced with a new key.